When a student robotics team's Claude agent gives odd advice, the mentor's first question is what the agent was actually handed: the code repository, the motor test data, or both. The team has been answering from memory.

Claude Managed Agents (beta) can report a session's attached resources. In the Anthropic Java SDK, call `resources().list(session.id())` and loop over `data()`. Each entry is a discriminated union, a value that is one of several variants, so test the variant before reading it.

```java
var listed = client.beta().sessions().resources().list(session.id());
for (var entry : listed.data()) {
    if (entry.isFile()) {
        var fileResource = entry.asFile();
        System.out.println(fileResource.id() + " " + fileResource._type());
    } else if (entry.isGitHubRepository()) {
        var repoResource = entry.asGitHubRepository();
        System.out.println(repoResource.id() + " " + repoResource._type());
    }
}
```

`isFile()` pairs with `asFile()`, and `isGitHubRepository()` pairs with `asGitHubRepository()`. Both variants offer `id()` and `_type()`, which gives the mentor one line per attachment.